**Q: We have our own claiming logic in TypeScript and plan to use `toolRunner()` per session. What setup falls on us?**

Two things: the context and the tool list. `client.beta.sessions.events.toolRunner()` is the session tool runner in Claude Managed Agents (beta), which runs tool calls for a single self-hosted session. You set up the `AgentToolContext` (the execution context with the working directory and path policy), call `betaAgentToolset20260401(ctx)` to get the standard tools, and pass the list as `tools`.

For concurrency, the runner takes `maxConcurrentCalls`, the same option that `EnvironmentWorker` has for how many of a session's tool calls can run at once.

The other SDKs match. Python has `client.beta.sessions.events.tool_runner()` with `tools` and `max_concurrent_calls`, and Go has `client.Beta.Sessions.Events.NewToolRunner()` with `Tools` and `MaxConcurrentCalls`.